You.com chose Claude as a key AI model for its platform for three reasons, according to Anthropic's customer story: advanced reasoning, the ability to handle complex tasks and a natural tone. The company also found Claude well-suited to productivity applications and to deep research scenarios, meaning those that require analysis of large amounts of information. These are You.com's own assessments, and the story does not name a specific Claude version.